A developer testing a code-formatting plugin for Claude Code listed extra tools in his test case and wrote a setup script. Yet the script never runs and Claude can only read files.

With `claude plugin eval` (Claude Code v2.1.269 or later), both are opt-in, and the flag must be passed for each run:

* `--scaffold` runs a case's `scaffold_script`, which supplies files and git state.
* `--allow-tools` makes tools beyond the read-only set available.

Editing files won't substitute for the flags. Neither a case's `allowed_tools` field nor a skill's own `allowed-tools` frontmatter can widen either one.

One exception exists. A mod in the plugin can still allow a call that goes beyond a grant, unless Claude Code's built-in guard blocks it. In v2.1.327 or later, the JSON result's `pluginHookApprovals` field appears when the run recorded such calls.